`download_url` is the field on a Zoom cloud recording file that holds the address to fetch it from, and that address requires authentication. The examples in the Zoom plugin's Recording & Transcription guide therefore send an `Authorization` header carrying a Bearer access token, whether the file is a recording or a transcript. The transcript download shows the pattern:

```javascript
const response = await axios.get(file.download_url, {
  headers: { 'Authorization': `Bearer ${accessToken}` }
});
```